**Operations note: reading the state of a federation issuer on the Claude API**

A `FederationIssuer` object represents an external OIDC provider that an organization trusts for workload identity federation. Several of its fields answer the questions that come up during an incident.

**Is Anthropic still fetching the signing keys?** Read `poll_status`, the live state of JWKS (JSON Web Key Set) polling. `consecutive_failures` counts fetch failures since the last success, `last_fetched_at` is when the last successful fetch completed, and `next_poll_at` is the next scheduled fetch, or null if polling is paused. Both single-issuer retrieval and list responses fill in `poll_status`, even for archived issuers. A null value does not prove a fault: it is typical for inline-key issuers, which are not polled, and it also appears when the status is temporarily unavailable or polling has not begun.

**Has polling been paused?** A timestamp in `jwks_polling_disabled_at` means the poller stopped after repeated fetch failures. Repair the upstream JWKS endpoint first, then POST `jwks_polling_disabled: false` to the issuer update endpoint. If the issuer backs a rule with any scope besides `workspace:developer` or `workspace:inference`, this step may require a Console session.

**Has the issuer been archived?** When `archived_at` is set, token exchange is rejected by all rules that reference this issuer.

**Who changed it, and when?** `created_at` and `updated_at` give the times of creation and of the last update. Three fields name the actors: `created_by_actor_id`, `updated_by_actor_id` and `archived_by_actor_id`. Each holds a tagged ID that begins with `user_` or `svac_`, or is null.